**Debugging a failed exchange from the token itself**

Some Workload Identity Federation failures on Claude Platform have to be traced through the JWT that the workload submitted. The checks run in sequence: the issuer claim `iss`, the audience claim `aud`, the subject `sub` together with the rule's `claims` entries, the time claims `exp`/`nbf`/`iat`, and last the reachability of the issuer's public keys (the JWKS). The claim comparisons need a readable payload first, which `jq` produces from the token held in `$JWT`:

```bash
jq -rR 'split(".")[1] | gsub("-";"+") | gsub("_";"/") | @base64d | fromjson' <<< "$JWT"
```